Zero Data Retention for Platforms, the Amazon Bedrock program through which a company offers zero data retention (ZDR) to its own customers (end customers), calls for a conversation with the Anthropic account team before setup begins. Give the team the list of AWS accounts you plan to use and point out which ones serve Claude Fable. Ask two questions as well: whether your company can offer ZDR, and whether terms you accepted earlier cover it. Any account that serves Claude Fable stays out of the opt-in until the team has replied.